Each element of the `data` array from the Claude Code Analytics API is a record, and a record describes one combination of dimension values rather than an actor's whole day. An actor, meaning a user or an API key, gets a record for each combination of `terminal_type`, `customer_type`, `subscription_type` and `is_remote` values seen on that date. Daily figures for an actor come from adding up all of that actor's records from this Admin API.